**Compliance API retention model**

Data reached through the Compliance API follows its own retention model, distinct from the retention window set in Claude Enterprise. The activity feed and remote session transcripts are kept for six years regardless of that window. Remote sessions are those run on Anthropic's servers, not on a member's machine. Local session transcripts from Cowork and Claude Code follow the organization's custom window when a finite one is set, and are kept for six years when none is set.